# Side by side: what changes between Claude Sonnet 5.5 and Claude Sonnet 5.6

A request that Claude Sonnet 5.5 accepts can come back from Claude Sonnet 5.6 as a 400 `invalid_request_error`. The table compares the two models on thinking settings and the earlier computer-use tool type.

| Request element | Claude Sonnet 5.5 | Claude Sonnet 5.6 |
| --- | --- | --- |
| `thinking: {type: "between_tools"}` | Accepted at effort `high` or below | 400 |
| `thinking: {type: "disabled"}` | 400 | 400 at every effort level |
| `computer_20251124`, Claude API | 400 | 400 |
| `computer_20251124`, Amazon Bedrock | Accepted | 400 |

The last row matters for Bedrock users. Claude Sonnet 5.5 rejects the earlier computer tool on the Claude API and Google Cloud, while Bedrock still takes it. That exception is gone for Claude Sonnet 5.6, and the tool becomes `{type: "computer_toolset_20260801"}`.

Claude Sonnet 5.6 shares these rules with Claude Opus 5.6:

- `disabled` and a fixed budget, `{type: "enabled", budget_tokens: N}`, fail at every effort level, on Amazon Bedrock too. `{type: "adaptive"}` replaces the budget.
- `speed: "fast"` is a 400 unless the Fast Mode page lists it for the platform.
- Structured-output and strict-tool schemas may use only JSON Schema keywords, so `nullable` causes a 400.
- Output that never matches its schema yields a 200 with `stop_reason: "schema_enforcement_failed"`, or a 400 on Amazon Bedrock.

The two 5.6 models part ways on data retention. Claude Sonnet 5.6, like Claude Opus 5.5, has no retention requirement. Claude Opus 5.6 returns a 400 under zero data retention (ZDR) or retention below 30 days, unless Anthropic has authorized the organization to use it with ZDR. On a cloud platform, 30-day retention may need turning on for Claude Opus 5.6.